Priya leads a payments team and keeps a file of review guidance in her repository. She has just rewritten part of it and wants evidence that the new wording makes automated review better before she asks six engineers to rely on it.

Claude Code 2.1.347 added `/eval-builder` for this question. The command tests `/code-review`, Claude Code's review command, on your past pull requests, and it lets you see whether a change to `REVIEW.md` helps. Because the test material is her team's own earlier pull requests, Priya can judge the edit against work that she already knows.

She starts it inside a Claude Code session:

```
/eval-builder
```

The command arrived as a beta on paid Claude plans, so Priya first confirms that her account is on one.